A data analyst at a logistics company builds a weekly slide showing which skills employees use. Half the rows in her export are labeled with strings that look like machine identifiers, and managers keep asking what they mean.

She is pulling from Get Skill Usage (`GET /v1/organizations/analytics/skills`), available on Claude Enterprise with a `read:analytics` key. Every row has a required string, `skill_name`, but for user and organization skill types and for plugin-delivered skills that value can be an opaque skill id, because usage reports generally withhold their user-defined names. The readable label is in a separate, nullable field, `skill_display_name`, which is filled where the name can be resolved.

Her slide should print `skill_display_name` when it has a value and fall back to `skill_name` when it is null.